**Shared laptop: where does the new `sub` belong?**

*During connector sign-up we deliberately treat existing sessions as logged out. Dana's session was still active, but Priya signed in with her own Claude account. I was about to save the Claude identifier on the session's user. OK?*

No. The `sub`, the identifier from the ID token that you use to look up an account, must not be stored on the account that the browser was already logged in to. Here, that's Dana's.

In sign-up from a connector, part of the signing in with Claude beta, the choice of account is yours when someone signs in as a different person. Decide, log the person in to that account, and name it on your permission screen, where they allow Claude access.